A newsletter business runs a scheduled agent that drafts each morning's digest. A separate script checks every few minutes whether the run went through, and editors still sometimes learn of a failure only when the draft is missing. The agent runs on Claude Managed Agents.

Webhooks, which notify an application when an event occurs, can take over from that script. Since June 30, 2026, webhooks for Claude Managed Agents cover the lifecycle of three kinds of resource: agents, deployments and deployment runs. The supported event types are grouped accordingly as Agent events, Deployment events and Deployment run events.

A failed scheduled run belongs to the deployment run lifecycle, so the developer handles those events and alerts the editors from the webhook handler. The same coverage lets the business react to a paused deployment or a newly published agent version, in each case without polling.